**What the ElevenLabs WebSocket API offers a Claude voice assistant**

The ElevenLabs WebSocket API, as described in the Claude Cookbook's ElevenLabs voice assistant notebook, keeps context across the text chunks it receives, which gives natural prosody (rhythm, stress and intonation). It also returns audio chunks as soon as they are ready. The notebook says it achieves the lowest possible latency with the best audio quality, which makes it the choice over sending Claude's reply to text-to-speech one sentence at a time.